**Who may pause an agent, and who owns the pause afterward**

On a self-hosted Claude Managed Agents server, the credential that sends a pause matters twice: it decides whether the request is allowed, and it decides who can lift the pause later.

Two kinds of people can pause an agent with a single sign-on token: an administrator and the person who created the agent. Their requests carry `Authorization: Bearer $ANTHROPIC_AUTH_TOKEN`. The server API key can stand in for a token when the server has no single sign-on, which is the default, or when a token can't be obtained. The key travels in the `x-api-key` header instead, and the server's single sign-on settings can refuse it.

The pause response records the actor. This shortened agent object shows a pause made with the server API key:

```json
{
  "id": "agent_local_011CYm1BLqPXpQRk5khsSXrs",
  "type": "agent",
  "status": {
    "type": "pausing",
    "paused_reason": {
      "type": "manual",
      "paused_by": { "type": "api_actor", "api_key_id": "server" },
      "paused_at": "2026-11-30T19:47:31.371070Z"
    }
  }
}
```

`status.type` moves from `pausing` to `paused`, usually within 30 seconds.

The server treats its API key as an administrator. Under the built-in roles, a pause set by an administrator can be lifted only by an administrator, so an agent's creator who lacks that role can't undo the pause shown above. Ownership can also change hands. Consider a creator who is not an administrator and who pauses her own agent. If an administrator then pauses the same agent, the pause now belongs to the administrator, and with the built-in roles the creator can no longer lift it.